The `server_tool_use` block is the content block that shows up in a Claude API response when a server-executed tool, one that Anthropic runs, is used. It carries a `type`, an `id`, the tool's `name` and its `input`. The `id` begins with `srvtoolu_`, and that prefix sets it apart from calls to client tools, which your own code runs.

```json
{
  "type": "server_tool_use",
  "id": "srvtoolu_01A2B3C4D5E6F7G8H9",
  "name": "web_search",
  "input": { "query": "latest quantum computing breakthroughs" }
}
```